The refusal ending is the part of a Claude Code worktree message that names why a git worktree (an isolated checkout) was declined, for example `launch from the parent checkout` or `it contains the protected checkout`. Each worktree-resume error in non-interactive `claude -p` runs and the Agent SDK embeds an ending shared with the interactive resume notices. It therefore maps to the same recovery steps as the endings of `Refusing to use <path> as an isolation worktree` errors. Some endings occur only in resume messages.